A developer at a game studio wants to label one Workspace as belonging to the platform team. He assumes he must build a full payload first, so his draft script collects a name, a color and an encryption key ID that he has no reason to send.

That work is unnecessary. In the Claude API, the Update Workspace endpoint (`POST /v1/organizations/workspaces/{workspace_id}`) has six body parameters, and every one of them is optional: `data_residency`, `display_color`, `external_key_id`, `name`, `tags` and `user_profile_id`. None is required, so a body that carries only `tags` is enough for his labeling task:

```json
{
  "tags": {
    "team": "platform"
  }
}
```

A body with only `name`, or only `display_color`, is possible in the same way.